**Q: Specter plugin for Claude: which tools look up a company, an investor or a person?**

Three tools with a `find_` prefix do lookups, one for each kind of subject:

- `find_company`
- `find_investor`
- `find_person`

The Specter plugin also includes `get_person_email` and `get_entity_memberships`. All five appear under Tools in Specter's Claude marketplace listing, which gives them by name only. Specter is a company discovery and research plugin built on its proprietary data and live signals, and its listing says users describe what they want in plain English and can find contact details within the conversation.